**Queued background-task completions in version 0.3.274**

Queued background-task completions were changed in version 0.3.274 of the TypeScript Claude Agent SDK to share a single model call. Every completion still gets a `result` message of its own. Only the last of those results has content, however; all the earlier ones are empty and report this value:

```ts
num_turns: 0
```